"What If the Odds-Maker Built This", the plugin by Lex from SigmaStudioz, states its aim in its Claude marketplace listing: "Run the numbers before the opinion". The listing then names four things that the plugin covers. They are expected value, break-even, how much the sample can tell, and the one variable that flips the decision.